**Troubleshooting: "XML parsing error: mismatched tag" during an LLM-judged evaluation**

**Applies to:** the Python end-to-end evaluation in the Claude Cookbook's "Retrieval augmented generation" guide of July 2, 2024, recorded with Claude 3 Haiku as generator and Claude 3.5 Sonnet as judge.

**Symptom.** Partway through the 100 questions, the log of the summary-indexing run (the guide's Level 2 pipeline) showed:

```
ERROR:root:XML parsing error: mismatched tag: line 9, column 2
```

**Background.** The judge compares a Generated Answer with a reference Correct Answer and replies in XML: a `<content>` block that contains an `<explanation>` and an `<is_correct>` value of true or false. That reply gets parsed, and parsing can fail.

**What was special about this question.** Question 13 was itself about XML tags. Its reference, written for Claude 3-era models, said that tags such as `<thinking>` and `<answer>` can be combined with chain of thought prompting so that Claude shows its step-by-step reasoning. It gave the example prompt "Before answering, explain your reasoning step-by-step in <thinking> tags". Claude 3.5 Sonnet quoted those tags literally inside its explanation, with no matching closing tags.

**What to check.** Read the raw verdict printed beside the error and look for literal tags in the explanation text. Here the printed verdict was still readable and said `false`, because the generated answer had not described using `<thinking>` tags to prompt Claude's reasoning.

**Did the run stop?** It did not, and question 14 was evaluated next. Progress can be followed through the running accuracy that the evaluation prints. This run reported `Processed 10/100 questions. Current Accuracy: 0.8000` and averaged about 4.5 to 6 seconds per question in its early stretch.